**Which lines in `docker-compose.yaml` disqualify a Claude Enterprise MCP tunnel from the no-gap update?**

Look at two things. First, the service list: only `setup`, `mcp-proxy` and `tunnel-client` are permitted, so any additional service rules the method out. Second, five items must be absent from the file: `name`, `networks`, `ports`, `container_name` and any named volume.

The no-gap method keeps a single Docker Compose host serving by running a second Compose project from the same directory before the first one stops. With a file that breaks either rule, you deploy the change with a gap instead, recreating the proxy and tunnel client together. A clean file isn't enough alone: the tunnel must also be below its tunnel client limit, and your MCP servers can't use the first project's Docker network.